**Briefing: how to read scores from the hiring-screener skill**

*Subject:* the scale and the dash used by the hiring-screener skill in Anthropic's Small Business plugin.

**The scale.** Each criterion in the rubric, the list of job requirements, is rated on four points. The skill rejects finer grading as false precision from a one-page document.

| Score | Means |
|---|---|
| 3 | Clear evidence, at or above what the role needs |
| 2 | Evidence of something close or adjacent |
| 1 | Little evidence, but not contradicted |
| 0 | Absent, or evidence points the other way |
| — | Cannot assess from what was submitted |

**Zero versus dash.** The last two rows have different consequences. A 0 is a score, and it earns none of the criterion's weight. A dash is not a zero. It sends the candidate to the "cannot assess" band and produces a question for them, not a rejection.

**Why a second number accompanies the score.** Assessed weight is the portion of the 100 available weight points that could actually be scored. In the skill's illustration, a candidate earns 35.0, 25.0 and 13.3 points from a 3 at weight 35, a 3 at weight 25 and a 2 at weight 20. Two other criteria, weighted 15 and 5, receive dashes. The total of 73.3 points is divided by an assessed weight of 80, and the reported score is 92. The skill says always to display the assessed weight next to the score, since 92 on 80 and 92 on 100 are very different candidates and the difference identifies what to ask.

**Caveat.** Anthropic states that the plugin does not provide HR advice and that outputs should be reviewed by the owner and, where appropriate, a qualified professional.